Stream first, send second, then wait for idle: that order describes the Python code that stands in for a `while True` Messages API loop after a move to Claude Managed Agents (beta). Given a created `session` and a `task` string, the code is:

```python
with client.beta.sessions.events.stream(session.id) as stream:
    client.beta.sessions.events.send(
        session.id,
        events=[{"type": "user.message", "content": [{"type": "text", "text": task}]}],
    )
    for event in stream:
        if event.type == "session.status_idle":
            break
```

The methods doing the work are `client.beta.sessions.events.stream()` for receiving and `client.beta.sessions.events.send()` for sending.